A product manager at a mid-sized software company is asked to gather names of development shops and consultancies that work with Claude. She would like to look past the biggest consulting brands and see who else is available.

The Claude Service partners directory, a marketplace page of experts who help organizations roll out Claude, has a tier named Select alongside Global Premier and Preferred. The firms shown under "Select partners" include 10Clouds Financial Institutions, 10K Advisors, 28Stone Consulting, 3Pillar Global, A.Team and Accedia.

Several of them state a specialty. 10Clouds Financial Institutions serves financial institutions and e-commerce organizations, 10K Advisors is a Claude and Salesforce consultancy, and 28Stone Consulting builds software for capital markets and financial services. These six are only part of the directory: its "All partners" list counts 420 firms, so she has more entries to read below them.